**Five mistaken beliefs about accepting workload authorization grants**

A workload authorization grant is a JWT that a self-hosted Claude Managed Agents deployment signs and exchanges at an OAuth authorization server for a token to call an MCP server. Each statement below is false.

**"The operator's tests passed, so the setup is verified."** Those tests exercise two checks only: `agent_id`, expecting `invalid_grant`, and `scope`, expecting `invalid_scope`. The rest have to be confirmed in the configuration, and a self-signed grant or client assertion must fail on its signature.

**"Keycloak is ruled out because it lacks checks."** The open-source server has no `typ`, `agent_id`, or `resource` check, but it is the one exception. "Set up Keycloak for workload authorization grants" compensates for the gaps and takes the place of the general trust steps, apart from giving the operator the server's details.

**"Any reachable token endpoint will do."** The `token_endpoint` in the RFC 8414 or OpenID Connect metadata must use `https` and have no query, and one on a private address must share the issuer URL's host. The metadata also needs the exact `issuer` and the grant type in `grant_types_supported`, served without a redirect.

**"One audience can cover sign-on tokens and agents' tokens."** When the server also issues the deployment's single sign-on tokens, the `audiences` of the deployment's `auth.issuers` entry must never appear in agents' tokens. If they did, an MCP server could call the deployment's API.

**"An MCP server can return `401` or `403` at any point."** It returns `401` for a missing or invalid token and `403` for a missing scope. After a tool has begun, failures are tool errors, or the deployment can repeat the request and run the tool twice.